**Anthropic seems to keep several change logs. Which one covers what?**

There are three places, split by product. The Claude Platform release notes list changes to the Claude API, the client SDKs and the Claude Console, with the newest entries first. They are at https://platform.claude.com/docs/en/release-notes/overview.

Claude Code has its own record, the complete CHANGELOG.md in the `claude-code` repository: https://github.com/anthropics/claude-code/blob/main/CHANGELOG.md.

Release notes for Claude Apps live in the Claude Help Center at https://support.claude.com/en/articles/12138966-release-notes. If you're tracking an API, SDK or Console change, start at the top of the platform release notes, where the latest updates appear.